Claude Desktop 19.56994.0 or later runs the Claude Code hooks that an organization sets in the Enterprise Admin Console, but only in Code sessions on the developer's computer. SSH sessions, WSL sessions, tasks, and chats go without them. A computer that has Claude Code managed settings adds two conditions for Code sessions: those settings must contain `"parentSettingsBehavior": "merge"`, and they must not set `allowManagedHooksOnly` to `true`.